# How to test a telemetry destination with curl on the Claude API

These steps send a test span to one of your organization's telemetry destinations through `api.anthropic.com` and read the outcome.

**1. Set the destination ID.** The `destination_id` path parameter is a string that identifies the destination to test. It begins with `tdst_`. Store it in `DESTINATION_ID`, and store your key in `ANTHROPIC_API_KEY`.

**2. Send a POST with an empty body.**

```bash
curl https://api.anthropic.com/v1/organizations/telemetry_destinations/$DESTINATION_ID/test \
    -X POST \
    -H 'Content-Length: 0' \
    -H 'anthropic-version: 2026-10-21' \
    -H "Authorization: Bearer $ANTHROPIC_API_KEY"
```

The command includes `anthropic-version`, although that header is optional on this endpoint.

**3. Read the body, not only the status line.** The Claude API answers with HTTP 200 when the destination returned a 2xx status, and it also answers with 200 when the destination did not. The body is a `TelemetryDestinationTestResponse` object whose `type` is `"telemetry_destination_test"`, and the verdict is in `result.type`, which is `success` or `failure`. A delivered span produces this response:

```json
{"result": {"type": "success"}, "type": "telemetry_destination_test"}
```

**4. Pause before testing again.** If you want to repeat the test on the same destination, wait 10 seconds first. A request that arrives sooner may be answered with status 429. The interval applies to tests of one destination.